# Briefing: what the Motherboard connector for Claude can and cannot do

**Subject.** Motherboard, a service knowledge platform for field service teams responsible for complex equipment and robotic fleets, is offered as a connector in Claude's marketplace on claude.com. The connector gives Claude read access to a company's Motherboard workspace so that staff can question Claude about their own operation and receive answers grounded in the company's tickets, equipment records, SOPs (standard operating procedures) and service manuals.

**Allowed and not allowed.**

| Claude can | Claude cannot |
|---|---|
| Read what the signed-in user may see in Motherboard | See anything beyond that user's permissions |
| Answer questions from company records | Create, change or delete anything |
| Look things up in the workspace | Take actions or post messages |

The visibility limit follows from how requests are made: each one runs under the user's own Motherboard account and role.

**Tool set.** Twelve tools are exposed. Three have names beginning with read (read_cited_page, read_sop, read_source_page), two with search (search_objects, search_service_knowledge), and two with get (get_motherboard_guide, get_object). The rest are count_linked, describe, list_objects, query_ontology and traverse_link.

**Access and exit.** A user needs a company-provided Motherboard account. Connecting takes the workspace name, which is the first part of the Motherboard web address, plus a sign-in with that account. Disconnection is available at any time under Settings > Connected agents in Motherboard.